Every Monday morning, Claude Desktop on Yuki's Mac compiles a summary for her marketing team without her starting it. Her company is moving from its cloud provider to Claude Enterprise, and she wants that weekly run to carry over.

The run is a scheduled task, and scheduled tasks migrate, on or off as before, when she signs in to her company's Claude Enterprise organization on the same computer and user account. Code tasks in untrusted folders are the exception.

Two prompts matter. When Yuki signs in, macOS may ask for access to Documents. She should allow it, so that scheduled tasks can migrate. Afterward, a migrated scheduled task may ask to use a tool. When it does, she chooses **Allow for all scheduled runs**.